Three people are building a recipe-scaling app in C#, and each has pasted a Claude API key into `Program.cs` to get going. Every merge now overwrites somebody's key. The official Anthropic C# SDK makes the pasted string unnecessary, because the default constructor finds credentials in the environment:

```csharp
using Anthropic;

AnthropicClient client = new();
```

Created this way, `AnthropicClient` resolves credentials from the `ANTHROPIC_API_KEY` environment variable, the `ANTHROPIC_AUTH_TOKEN` environment variable, or a profile created by running `ant auth login`. Each teammate sets up whichever of the three suits their machine, and the checked-in code stays identical for everyone. This no-argument form is the preferred choice for local development, and a key should not be hardcoded.